To skip pointless reviews, a chip design firm's script ignores any plugin version that lists no components. It just skipped a version that brings a language server to engineers' sessions.

The script should read `reach` from the Plugins API for Claude Enterprise instead. `components` does not list monitors, LSP (Language Server Protocol) servers, workflows or app settings, while `reach`, the summary of how far a version extends, counts everything declared. An empty `components` list can therefore belong to a `privileged` version, or to a `remote` one.

For a version that is not `remote`, any of these files is enough to make it `privileged`:

```
monitors/monitors.json
.lsp.json
workflows/
```

The first counts as a monitor, a background command that keeps running during a session. A `.lsp.json` at the plugin's root counts as an LSP server. Any file in a root `workflows/` folder counts as a workflow, a script that Claude Code can run.